Supported advisor sets in the Claude API's advisor tool (beta) define which models may guide a given executor, the model doing the task. Several executors have identical sets:

- Claude Opus 5.6, Opus 5.5, Opus 5, Fable 5 and Mythos 5 share 9 advisors: Mythos and Fable at 5.2, 5.1 and 5, plus Opus 5.6, 5.5 and 5.
- Claude Opus 4.8 and Opus 4.7 share 13: those 9 plus Opus 4.8, Opus 4.7, Sonnet 5.6 and Sonnet 5.5.
- Claude Haiku 5.5 and Sonnet 5 share 15: those 13 plus Sonnet 5 and Haiku 5.5.